**Q: If we accept the EFS terms and change our minds next week, is there a toggle to back out?**

Your company can't undo that itself. Accepting the terms for Enterprise Frontier Safeguards (EFS, in beta) is one of the setup choices you can't reverse on your own, as are linking another of your organizations and selecting **Customer use**. These choices come up in Anthropic's Verification Portal at https://portal.anthropic.com, where you open **Enterprise Frontier Safeguards** under **Programs** and click the setup button shown, such as **Finish setup**.

The first step of turning on EFS comes before any of that: read what getting access changes. Do that reading, then answer how each organization is used, confirm the program requirements, and accept the terms.